Faster, more frequent scans come with a warning in Anthropic's free service for open-source maintainers: "a report can be wrong." Both the speed and the risk have the same cause, which is that the model's reports are passed on directly, without human review or triage. Anthropic stated this trade-off on Oct 8, 2026, when it announced that the service, OSS Scanner, was available.